**`null` in `stop_details.category` and `stop_details.explanation`**

`stop_details.category` and `stop_details.explanation` describe a Claude API refusal, a 200 response with `stop_reason: "refusal"`. Both are `null` together when the refusal maps to no named category. That `null` is final, not a placeholder for a value that comes later. `category` is meant for code, which should accept values it doesn't recognize. `explanation` is meant for display and shouldn't be parsed. In Python, on the parsed JSON:

```python
details = response["stop_details"]
if details["explanation"] is not None:
    print(details["explanation"])
```